**Gmail connector in the Claude apps**

The Gmail connector lets Claude search and analyze a person's emails. A connector is an integration that links Claude to an outside service, and Gmail has one of its own. It is separate from the Google Calendar connector, which covers meetings, attendees, availability and events. Someone who wants Claude to look through email messages uses Gmail, while someone who wants to know about next week's conflicts or add a meeting uses Google Calendar.